Model deprecations is the page where Anthropic publishes the lifecycle status and retirement commitments for every Claude model. Its address is https://platform.claude.com/docs/en/about-claude/model-deprecations. A retirement commitment states a date before which a model will not be retired: Claude Opus 5.6, for example, retires not sooner than December 21, 2027. The page is also the reference for retired models, which may still be available on other cloud platforms.